While logging responses from a recipe planning agent on `claude-opus-5-5`, a developer sees blocks like this ahead of tool calls and suspects a parsing bug:

```json
{ "type": "thinking", "thinking": "", "signature": "Es8CCkYICxIM..." }
```

The default setting explains it. Models that support progress updates, the short notes Claude writes before tool calls as `thinking` blocks, use `"omitted"` as the default thinking `display` value. With `"omitted"`, progress update blocks come back with empty text. The developer never set `display`, so the default applied.

To read the notes, he has to pick another value. `display: "updates"`, which needs the `thinking-display-updates-2026-08-18` beta, gives text only to progress updates. `display: "summarized"` also returns update text, but nothing then tells updates from reasoning. Progress updates are a beta feature.